**A broken skill that works until the pane reloads**

A skill file from the bootstrap endpoint can break without users noticing at first, because the Claude Office add-in falls back on the copy already in the pane until some later load succeeds. That copy lives only in memory, so reloading the pane while the file remains broken makes the skill disappear until it loads. Admins of Claude for M365 on third-party platforms get one OpenTelemetry warning per failed skill, unnamed, whose `reason` is a fixed value (older versions sent the error text): `Bootstrap skill failed to load`.